**Q: When I refuse a host in the Anthropic Sandbox Runtime, the agent just sees "user denied" and has no idea what to try next. Can I tell it why?**

A: You can. Have the ask callback, the optional second argument to `SandboxManager.initialize`, resolve to `{ allow: false, reason: '...' }`. The connection is denied, and your `reason` replaces the generic `user denied` text in the violation line. Whoever reads the `<sandbox_violations>` block, a model included, then learns why and what to do instead. The sandboxed client sees the reason too, as the status phrase of the `403` that answers its CONNECT. Check that `SandboxManager.askCallbackDenyReason` is `true` first, because an older Anthropic Sandbox Runtime release would read the object as an allow.